**Questions and answers: why Claude Enterprise connector tools still ask for approval**

These answers apply to Enterprise members whose role is set to "Custom" and whose custom roles carry connector permissions, the settings that control tools on connected apps such as Slack.

*My role grants Always allow. Why do I confirm each call?*
The per-tool policy under Organization settings > Connectors may be stricter. That organization-wide policy is the ceiling, and Claude applies whichever is stricter, the policy or your role grant. A role can narrow access inside the policy but can't exceed it.

*Where did "Always allow" go in my approval menu?*
Your effective ceiling, the combined result of role grants and organization policy, limits the menu. The full list is "Always allow," "Needs approval," and "Blocked," with "Always ask" added where available. Under a ceiling of Always ask, both "Always allow" and "Always ask" are removed. Under a ceiling of Blocked, the tool is grayed out.

*Why did my scheduled task finish without a tool?*
Tools on Always ask remain available, but each call needs your confirmation. A scheduled task in the cloud may therefore wait for approval or finish without them. Once Claude Desktop is up to date, scheduled tasks on your computer do likewise, apart from Claude Code routines.

*Why does Claude Code prompt when my connector permissions allow the tool?*
Managed Settings policies also apply there, and the more restrictive side wins. Both must allow a tool for it to run without a prompt.

*And Claude Cowork?*
Write-capable connector tools pass one more gate in Cowork, an organization setting named Allow "Always allow" for connector tools. It is off by default, and role grants can't override it.